What would a proof-checking workflow add to an ordinary verify-and-refine loop? One answer has six parts: check the intended interpretation before solving, hide the solver's thinking and other verdicts from each verifier, hunt for specific mistakes, weight the vote asymmetrically and stop it early, abstain when unsure, and polish only after verification. Anthropic's math-olympiad skill, in the claude-plugins-official repository, claims these as its differences, naming them the specification-gaming check, dual context isolation, pattern-specific attacks, asymmetric vote plus pigeonhole exit, calibrated abstention and presentation pass.